Action items are the first section a reader meets in an Enterprise Search digest, directly after the "[Daily/Weekly] Digest" title with its date or date range and the line naming the sources scanned. Each one is a checkbox entry giving the person, source and date. Decisions Made follows, then topic or project groups that attribute activity to its source, then two closing lists:

```
## Mentions
- [Mention context] — [source] ([date])

## Documents Updated
- [Doc name] — [who modified, what changed] ([date])
```

This layout is the template in the digest skill of Anthropic's Enterprise Search plugin.